**The code execution sandbox and large tool results in MCP Apps**

Claude's code execution sandbox changes how large tool results are delivered in claude.ai and Claude Desktop. While the sandbox is active, a result longer than approximately 150,000 characters is written to the sandbox filesystem instead of being passed inline to the conversation. An MCP App, the app that renders with a Model Context Protocol (MCP) tool call, is then handed a pointer to the stored file. Lacking the structured content it needs, the app never hydrates and doesn't render.